`ANTHROPIC_API_KEY` and `CLAUDE_CODE_OAUTH_TOKEN` are the two credentials that can carry Claude Code authentication from one GitHub codespace to another. The OAuth token comes from running `claude setup-token`. Store either one as a Codespaces secret, and Codespaces makes it available inside the container as an environment variable automatically.